**Token use climbs on trivial requests**

Subtitle files are the daily input of a localization service, sometimes one, sometimes a whole season. The developer notices that even single-file checks get farmed out to several background workers.

With dynamic workflows in Claude Managed Agents (beta), the agent determines when to start a workflow run, a background program that runs many agents. Every agent in a run uses tokens, so runs should be kept to tasks that need them. The system prompt should name both sides: the domain tasks that call for a run and the small ones the agent does itself. A contract-review agent draws the line like this:

```text
When you're asked to review more than a few contracts, start a workflow run that reads them in parallel and combines the findings. Review one or two contracts yourself, without a run.
```

Swapping "contracts" for "subtitle files" adapts it. Amazon Bedrock lacks the required `multiagent_20261001` type.